Two kinds of Claude traffic leave a recruiting platform's Java service. Recruiters ask live questions about job postings, and a one-time backfill rewrites old listings in bulk. The team cares about traces for the live questions only, and someone proposes moving the backfill to a separate process to keep it out of the picture.

A second process is more than the job needs. The Anthropic Java SDK switches OpenTelemetry off per client, so an untraced client can live beside a traced one in the same application:

```java
var client = AnthropicOkHttpClient.fromEnv();
var quietClient = AnthropicOkHttpClient.builder().fromEnv().openTelemetry(false).build();
```

The backfill code receives `quietClient`, built with `.openTelemetry(false)`. Recruiter requests keep using `client`, with the tracer provider registered before the first call that should be traced.